**Count, slashes, and accents: what to check in an imported domain filter**

Three quick checks catch entries that Claude Managed Agents (beta) treats more strictly than Messages API domain filtering. Count the domains, because 65 is one more than a list can hold. Look for a path such as `example.com/blog` in a `web_fetch` list, where paths are not accepted. Scan for non-ASCII characters, which the Messages API tolerates but discourages and which Managed Agents disallows. Breaking any of these rules in `allowed_domains` or `blocked_domains` produces a 400 `invalid_request_error`.